**`extra_body` as a narrow exception for sampling parameters**

`extra_body` can hold `temperature`, `top_p` or `top_k` on the `anthropic` Python SDK 1.x, where passing these sampling parameters directly in SDK calls breaks. The default fix is to delete them. Relocating one to `extra_body` makes sense only when three conditions hold together: the code still sends API version `2023-06-01` after the upgrade, the call pins an older model, and the call visibly depends on the setting. The project owner should confirm that reliance.

```python
extra_body={"temperature": 0.2}
```